The Python SDK's `stream` method, called as `client.beta.sessions.events.stream(session.id)`, returns a context manager for following a Claude Managed Agents session in real time (the feature is in beta). Iterating over the stream yields the session's events while the agent works. Its coverage has a fixed starting point: whatever the session emitted before the stream opened is not delivered on it. In the code below, `client` is the SDK client and `session` is an existing session.

```python
with client.beta.sessions.events.stream(session.id) as stream:
    for event in stream:
        print(event.type)
        if event.type == "session.status_idle":
            break
```